# The anatomy of a Claude Code plugin directory

Each kind of component in a Claude Code plugin has a fixed location. Locations are relative to the plugin root, meaning the plugin's own directory, which is also the path you give to the `--plugin-dir` flag when loading the plugin for a session. A plugin doesn't need all of these locations. You create only the ones you use.

Most plugins begin with some of these six:

- `.claude-plugin/plugin.json` is the manifest, the JSON file that names and describes the plugin.
- `skills/` contains one directory per skill, each with its own file at `<name>/SKILL.md`.
- `commands/` contains flat Markdown files.
- `agents/` contains one Markdown file for each subagent.
- `hooks/hooks.json` configures hooks.
- `.mcp.json` defines MCP servers.

Three entries deserve a closer look.

The files in `commands/` are the older form of skills. For a new plugin, put that content in `skills/`.

The hook file has a required outer structure. Its top level holds a `"hooks"` key, and the value of that key is shaped exactly like the `hooks` value in a Claude Code settings file.

The manifest can be absent when you load with `--plugin-dir`. In that case Claude Code takes the plugin's name from its directory. Suppose `./greeter` contains `skills/hello/SKILL.md` and no manifest:

```bash
claude --plugin-dir ./greeter
```

Claude Code names this plugin `greeter`. A plugin's name prefixes its skills and agents, so the skill runs as `/greeter:hello`.